A nonprofit's finance officer enters a fifteen percent overhead rate into a budget model by typing 15, and the cell displays `1500.0%`.

Anthropic's xlsx skill, in the anthropics/skills repository, addresses this in its conventions for financial models, which apply unless the user says otherwise or the existing file already does something else. Percentages are formatted as `0.0%` and stored as fractions. Under that format, `0.15` renders as `15.0%`, while storing `15` renders as `1500.0%`. The officer's cell should hold `0.15`.

```python
sheet['B6'] = 0.15
sheet['B6'].number_format = '0.0%'
```

Here `sheet` is a worksheet in openpyxl, the Python package the skill uses to create and edit workbooks, and `number_format` is the cell's display setting. The skill also has zeros render as `-` in financial models, percentages included.